Hannah administers Claude Enterprise for a publisher. Her colleague in device management has deliberately left the `allowedWorkspaceFolders` key out of the laptops' policy so that no folders get dropped while Claude Desktop migrates from the company's cloud provider. Browsing the admin pages, Hannah sees a way to restrict folders there and considers tightening it today.

She should wait. A list set under **Allow workspace folders** in **Organization settings > Capabilities** can limit the migration in the same way as the `allowedWorkspaceFolders` key, which makes the migration leave out folders that are outside the list.

For an organization that keeps the key out, two changes are off limits until all users have finished migrating: choosing **Allow only the folders on the list**, and turning the **Allow workspace folders** setting off.